People in a Claude Enterprise group get the permissions of the group's attached roles and fall under the group's spend limit when one exists. Both end once the group is deleted: the role permissions go away and the group spend limit stops applying. Organization membership survives, so each person still belongs to their organization afterward. These are the effects of the Admin API call `DELETE /v1/organizations/rbac_groups/{rbac_group_id}`.